**Who is Fiona Fung, and what did she talk about at Code w/ Claude SF 2026?**

Fiona Fung spoke at Code w/ Claude SF 2026 as Director of Engineering for Claude Code and Claude Cowork. Her subject was how the Claude Code team's processes and structure changed once agentic coding, in which Claude assists with the writing of code, became the team's default way of working. Anthropic published her account under the title "Running an AI-native engineering org." In it she went through the norms the team rewrote for planning, context gathering, code review and team makeup, explained how those norms were rolled out, and named three numbers that engineering leaders can track to see whether new processes are sticking.